A security engineer has restricted Claude Code to her company's centrally deployed permission rules and switched the sandbox on. In a test, she notices that a shell command can still write to a folder and reach a domain that appear only in one developer's personal settings.

This is a known gap in the managed setting `allowManagedPermissionRulesOnly`, which limits which permission rules from developers' settings apply. When the Claude Code sandbox is on, a developer's `Edit` allow rules and `WebFetch(domain:...)` allow rules still have an effect. If they sit in a user, project, local or `--settings` file, they can widen what shell commands can write to and connect to, even with the key set to `true`. The engineer shouldn't count on this key alone to fix the sandbox's limits, and should look separately at which sandbox settings an administrator can lock.